How does a Go program confirm that Claude API prompt caching is producing hits? It inspects the token usage reported on the response. After marking content for caching with `CacheControl` and sending the request, look at the two cache counters that the Anthropic Go SDK exposes on `resp.Usage`: `resp.Usage.CacheCreationInputTokens` and `resp.Usage.CacheReadInputTokens`.

```go
fmt.Println("created:", resp.Usage.CacheCreationInputTokens, "read:", resp.Usage.CacheReadInputTokens)
```